Sign-in connections in Sign in with Claude (beta) end without any message to the app. Each one links a user's Claude account to the app and is created when the user approves offline access, which lets the app keep its access. Anthropic doesn't notify the app when a connection ends. What the app observes instead is a failed token refresh carrying the error `invalid_grant`. At that point it should regard the user as signed out and have them sign in again with offline access.